**A feature seems to be missing at the office**

A sales analyst sees a friend at another company use a Claude capability that she cannot find when signed in with her employer's login. She reloads the page, tries a second browser and concludes that something is broken.

The cause may be a decision rather than a fault. Her employer is on the Enterprise plan, one of the two Claude for Work plans alongside Team. On Claude for Work, the organization determines which Claude services and features a member can access, and it may choose to limit certain functionality.

Two people at different organizations can thus have different things available to them. Since her organization may also have internal policies on Claude for Work usage, the Primary Owner, the person designated to manage the organization's Work accounts, is the one to ask for guidance.